**Review checklist for code that writes Jira Cloud issues**

A reviewer can test issue-writing code against the Jira Cloud endpoint reference in the `jira-api` skill of Anthropic's claude-tag-plugins repository.

**Check that metadata is read before a create.** The required and available fields for a type come from `GET /rest/api/3/issue/createmeta/{projectKey}/issuetypes/{typeId}`, with entries shaped `{key, name, required, schema, allowedValues}` under `.fields`. The shorter path ending in `/issuetypes` lists the project's types under `.issueTypes`. Both responses are paginated.

**Check the create body.** `POST /rest/api/3/issue` expects everything inside `{"fields":{...}}`: `project.key`, `issuetype` by name or id, `summary`, and a `description` in Atlassian Document Format (ADF), which is a JSON tree. It can also hold `priority`, `labels`, `assignee.accountId`, `components`, `fixVersions`, `parent.key` and `customfield_NNNNN` entries. The reply contains `key`, `id` and `self`.

**Check batch sizes.** `POST /rest/api/3/issue/bulk` takes `{"issueUpdates":[{"fields":{...}}, ...]}` and is limited to 50 issues.

**Check which fields an edit touches.** `GET /rest/api/3/issue/{keyOrId}/editmeta` reports what is editable on that issue and respects screen configuration.

**Check the update form.** With `PUT /rest/api/3/issue/{keyOrId}`, `fields` sets values and `update` carries operations such as `{"labels":[{"add":"x"},{"remove":"y"}]}`; the two may be combined. Success is status `204`.

**Check removals.** `DELETE /rest/api/3/issue/{keyOrId}` needs `deleteSubtasks=true` when the issue has subtasks. Archiving uses `PUT /rest/api/3/issue/archive` with `{"issueIdsOrKeys":[...]}` and is a Premium feature.